**Q: Two reads of the same Claude Tag channel look identical except for the timestamp. Bug?**

That's expected. In the Claude Tag API (beta, Claude Enterprise organizations only), a Slack channel's `updated_at` moves when a setting changes through the API, in claude.ai, or in Slack. It can also move for a change that never appears in any response, which fits what you saw.

Use a later value as a cue to read the channel again and compare the settings with your previous copy. Don't take it as proof that a setting changed. The field is spelled `updatedAt` in the Java and PHP SDKs and `UpdatedAt` in the C# and Go SDKs.